**Fixing a flagged `rm -rf "$DIR"/*`**

If `DIR` is empty, `rm -rf "$DIR"/*` deletes from the filesystem root, so Claude Code treats a glob or trailing slash under a variable as a critical path, meaning a target it protects from `rm` and `rmdir`. Its prompt identifies the offending `rm` and describes how to change it. Either spell out a literal path, or make each expansion fail on an unset or empty variable by writing `rm -rf "${DIR:?}"/*`. A fully guarded command needs no prompt in `bypassPermissions` mode, provided no other critical-path check catches it. Variables that are normally set, like `$HOME`, call for the literal path instead.